**Reviewer's Checklist for an S&P Global Corp Dev Tear Sheet**

The S&P Global plugin in Anthropic's financial-services GitHub repository warns in its README that generated outputs are not guaranteed to be correct and should always be verified. This checklist restates what its tear-sheet skill specifies for the Corporate Development (Corp Dev) version, a target evaluation profile for an internal team weighing a potential acquisition.

**Length**
- The default is 1-2 pages. According to the skill, Corp Dev teams accept denser profiles and won't penalize a substantive second page.

**Company header**
- It lists company name, HQ location, founded date and employees.
- Ticker and exchange appear for a public company and are omitted for a private one.
- The enterprise value field uses market cap for public companies and the latest valuation for private ones.
- Ownership type is stated, for example public, PE-backed or founder-led, and a Strategic Relevance line is present.

**Business & Product Overview**
- The text is rewritten, not pasted from the CIQ (Capital IQ) company summary.
- It is one paragraph of 4-6 sentences.
- It covers core products and the problem they solve, technology or platform architecture at a high level, differentiators and moat, customer segments, and current strategic direction.
- An acquirer can readily spot overlaps and complements.

**Customer analysis**
- Concentration, customer type (enterprise, SMB or consumer), geographic mix and contract structure (subscription, transactional or license, if known) are addressed.
- Where data was sparse, the text gives what can be inferred from the business description and relationships.
- Any data returned on top customers or revenue concentration is highlighted prominently. The skill regards concentration as the single most important signal and calls the question of whether the top 5 customers exceed 30% of revenue critical for acquisition risk.